Marcus, an Owner of a medical billing firm's Claude Enterprise organization, is asked to finish the healthcare setup while the head of IT is away. The firm handles protected health information and has a Business Associate Agreement with Anthropic. At **Organization settings > Data and privacy**, below the **HIPAA configuration** row, he finds a row whose title ends in "HIPAA configuration", with an **Apply** button beside it.

That row means the unified HIPAA configuration isn't applied yet. This is the organization setting that lets an Owner turn on Claude Code cloud sessions, cloud scheduled tasks, and Remote Control. Marcus can't finish the job himself, since only the Primary Owner can apply it. Applying it can't be undone. If the **Apply** button is grayed out for the Primary Owner, hovering over it shows the reason.